`session_resource_id` is a string field on the `BetaManagedAgentsDeleteSessionResource` object, the confirmation returned by the Claude API's beta Delete Session Resource endpoint for Managed Agents. It holds the ID of the session resource that was deleted. In an example response it appears as:

```json
"session_resource_id": "sesrsc_011CZkZBJq5dWxk9fVLNcPht"
```

It is the field to use in place of the deprecated `id`.